**Q: We were early adopters of MCP tunnels in Claude Enterprise, back in the research preview. Aren't we grandfathered in?**

You aren't. Access from the research preview doesn't carry over, so taking part in it doesn't give your organization access to MCP tunnels. To see where you stand, open your research preview tunnel's page in **Organization settings > Tunnels** in claude.ai. A **Beta** badge or a **Beta token** on that page tells you the organization has access. When neither one appears, ask your Anthropic account team for access to MCP tunnels, and then check the page again. Your existing research preview tunnel keeps working in the meantime.